Why did the meal planner quit? A fitness app tries to tell users by reading the reason attached when the session comes to rest, but the reason arrives late and sometimes says only that input is needed.

Claude Managed Agents (beta) with async tools doesn't idle a thread the moment a stop cuts the turn short. If no message comes, the thread goes idle once every script that the agent started has ended or needs an answer. An error that comes as a thread starts to run again is the exception.

The idle event's reason depends on what remains. With no script open, it carries the stop's own reason, such as `budget_reached` or `retries_exhausted`. When a tool call waits on the application, it carries `requires_action` instead. The app should handle `requires_action` as a possible result of a stop.